**Why does Claap claim its answers in Claude are consistent from one run to the next?**

Claap's reasoning rests on where the answers come from. Claap records calls, syncs emails and labels customer signals into structured fields. According to its listing in the Claude marketplace, the plugin's answers are read from those structured fields, not inferred from raw recordings. Because of that, the listing says, answers "come back sourced and consistent instead of re-derived on every run." This is Claap's own description of how its plugin behaves.